**Anthropic approved our program a while ago, yet my workspace shows as inactive for it in the Claude Console. How do I troubleshoot that?**

Look for a requirement of the program that the workspace doesn't meet. As an organization Admin, open the workspace in the Claude Console, select "Manage," then "Programs," and read the Qualifications panel, which shows unmet requirements. There may be more than one, so fix each of them and then try again. With the Cyber Verification Program, for example, the fix is to turn on data retention under Manage, then Privacy controls, and select "Rerun." A working workspace shows the program as Active.